A customer-managed encryption key on your default workspace doesn't reach back to existing endpoints of Claude API organization webhooks (beta). On an endpoint created before the key took effect, `name`, `description`, and the signing secret each stay under Anthropic's key until a request encrypts them. No field reports which key protects a value. Two requests move the values under your key:

```
POST /v1/organizations/webhooks/{webhook_endpoint_id}
POST /v1/organizations/webhooks/{webhook_endpoint_id}/regenerate_signing_secret
```

The old secret stops working at once when you replace it, so update your receiver right away.